# Worked Example: From Notebook Function to End-to-End Promptfoo Run

A developer has finished `guide.ipynb`, the tutorial notebook of the Retrieval Augmented Generation (RAG) cookbook in Anthropic's claude-cookbooks repository. The notebook used Claude Haiku with default sampling settings, and the developer now wants to see how other models do on the same system. The cookbook's end-to-end evaluation uses Promptfoo for this purpose: to experiment with different models. Promptfoo can connect to many different LLMs from different platforms, which it calls providers.

Opening the end-to-end config, the developer finds 3 prompts, one for each method. The functions behind them look familiar, since they match those in the notebook. The single difference is that they stop short of calling the Claude API and return the prompt instead. Promptfoo takes over from that point, orchestrating the API calls and storing what comes back.

The developer also notices that these prompt functions are written in Python. The reason is reuse: RAG needs the `VectorDB` class, which is defined in `vectordb.py`, and Python prompt functions can use that class.

With the required API keys set as environment variables, the developer moves to the `evaluation` directory and starts the run:

```
npx promptfoo@latest eval -c promptfooconfig_end_to_end.yaml --output ../data/end_to_end_results.json
```

The command names `promptfooconfig_end_to_end.yaml` as the config and sends the results to `end_to_end_results.json` in the `data` folder.